`message.session_id`, the session ID in the Claude Agent SDK response stream, is optional for file checkpointing. It is needed only when the app wants to rewind later, after the stream completes, because that rewind resumes the session. An app that calls `rewindFiles()` immediately, while it is still processing messages from the stream, can skip capturing the session ID and keep just the checkpoint UUID.